Not every person, project or term that turns up in a scan of someone's messages, emails, documents and meetings is equally certain, so Claude sorts them by confidence. High-confidence findings are offered for direct addition under "Ready to add," findings that call for a question to the user go under "Needs clarification," and the rest are noted for later as "Low frequency / unclear." This grouping is how the `start` skill of Anthropic's productivity plugin presents its comprehensive-scan findings.